Claude Opus 4.8, Claude Sonnet 5 and Claude Haiku 4.5 can turn off thinking through the Messages API on every platform that supports the feature. That includes Amazon Bedrock and Microsoft Foundry (hosted on Azure), the two platforms with shorter model lists. Claude Opus 5, Claude Haiku 5.5 and Claude Sonnet 5.5 have the same platform reach, with one condition attached: they turn off thinking only at `high` effort or lower.